**Q: Quick way to verify `ant` is really using Claude Models on Google Cloud (Anthropic managed)?**

Run this once setup is done:

```bash
ant auth status
```

`Google Cloud` should appear as the active credential, which confirms that the `ant` CLI is set for the Anthropic-operated Claude API reached through your Google Cloud project.

If something else is active, there are a few things to check. Your `ant` should be 1.43.0 or later, since versions before 1.39.0 ignore the Google Cloud settings. `GOOGLE_CLOUD_PROJECT` by itself doesn't select this platform, so set `ANTHROPIC_GOOGLE_CLOUD_PROJECT` or `ANTHROPIC_GOOGLE_CLOUD_WORKSPACE_ID`. Higher-ranking settings such as `ANTHROPIC_API_KEY`, `ANTHROPIC_AUTH_TOKEN` and `ANTHROPIC_PROFILE` need to be unset.